# What the telemetry export of Claude Desktop on 3P contains

Claude Desktop on third-party (3P) has a telemetry export that delivers session activity to an organization's own OpenTelemetry collector. It operates independently of what is sent to Anthropic. For an environment that disables Anthropic-bound telemetry, it is the recommended means of keeping an audit trail, although it doesn't amount to a complete record of a session.

By default, the export consists of session metadata: event names, durations, token counts, result counts, and errors. It identifies the signed-in user, and from Claude Desktop 20.12914.0 onward it includes a project ID. Message content is left out by default. Incognito chats don't appear in the export at all.

Content capture is controlled by the key `otlpContentCapture`. Two kinds of records can hold text from the user even while that key is off.

The first kind comes from skill scanning. An organization that turns skill scanning on receives `custom3p_skill_scan_completed` records, which report scan results. Claude Desktop 20.10192.0 or later also exports `custom3p_plugin_scan_completed` records for uploaded plugins. The summary in such a record can quote the skill or plugin.

The second kind comes from ratings. In Claude Desktop 20.3155.0 or later, a user can mark a reply in the Claude tab as **Good response** or **Bad response**. Each rating becomes a `custom3p_reply_rated` record that holds the rating, the reason that the user picked, and the comment that the user typed. The conversation isn't part of the record. Claude Desktop delivers ratings to the organization's collector and doesn't send them to Anthropic.